Writing to Teams is not possible through one of the Claude for Manufacturing plugin's supported connectors, and any other write through it requires an admin to opt in first; until then it only reads. The connector in question is provided by Anthropic and serves Microsoft 365, which the `custom-connector` skill's known-systems registry ranks at Tier 1 of its access ladder.